A phrase like "last month" in a request is a time constraint, and "that email" or "the doc" is a source hint that points toward a particular tool. Claude is told to pick out both, along with three other elements: explicit filters, entities (people, projects, teams, tools) and intent (whether the user wants a decision, document, person, status update or conversation). This five-part reading is the query-parsing step of the `search` skill in Anthropic's enterprise-search plugin.